**"Commands Not Received" in the Zoom plugin's Linux troubleshooting notes**

"Commands Not Received" is one of the common issues listed in the Zoom plugin's Linux example for the Zoom Video SDK command channel. The stated cause is that the channel has not connected yet. The stated fix is to hold off sending until the delegate callback `onCommandChannelConnectResult(true)` has fired, placing sends inside its success branch.

```cpp
void onCommandChannelConnectResult(bool isSuccess) override {
    if (isSuccess) {
        // NOW safe to send commands
    }
}
```